When it interrupts a restart from `requires_action`, an `exhausted` error from outside a model request delays the input that you sent. This applies to Claude Managed Agents (beta) sessions with async tools, and only while a call on that thread still waits on you. The error is a `session.error` event whose `retry_status` type is `exhausted`. Your message or answer stays unread until the thread gets its next input. Meanwhile the thread idles at `requires_action` again with its scripts open.